At a game studio, several designers try out a level-writing agent on Claude Managed Agents (beta). Some launch sessions from the Claude Console, and others use their own keys. The studio's existing reporting script reads the usage report from the legacy Usage and Cost API, and its maintainer wants to attribute this usage to people.

That report already includes Managed Agents session usage. Grouping it by `account_id` shows the ID of the member who started the session. This attribution covers two kinds of sessions: those started in the Console, and those started with a personal key scoped to a single workspace.

Sessions launched with a workspace key or by a deployment are reported differently, under `service_account_id`, so the script needs that grouping to see which account they fall under.